**Extracting tool arguments takes a second decode**

Getting at an argument such as a file path in a Claude Enterprise local session transcript requires one more JSON parse after the Compliance API response itself is decoded, because the arguments arrive as an encoded string. That second parse is safe only while the block's `truncated` flag is `false`. A string shortened by the byte cap no longer forms valid JSON, and the fix is to refetch with a higher `tool_use_input_max_bytes`. The string in question is the `input` field of a `tool_use` block, whose other fields are `id`, `name` and `truncated`.